The cold-start-interview skill of the regulatory-legal plugin (anthropics/claude-for-legal) includes a notice for non-lawyers, whether or not they have attorney access. Claude is told to give it once and not to repeat it on every output. The notice confirms that every feature remains available: research, review, drafting and tracking. It then names a change in framing. Outputs are presented as research for attorney review and not as verdicts, so "GREEN — sign it" is replaced by findings and the questions to ask before signing.